**Anthropic managed vs. Google managed: any difference for refused streams?**

*We're choosing between the two Claude Models on Google Cloud offerings, with Microsoft Foundry as a third candidate. I assumed the Anthropic managed one would get more refusal support. True?*

All three are listed identically. On Claude Models on Google Cloud (Anthropic managed), Claude Models on Google Cloud (Google managed) and Microsoft Foundry, streaming refusals have status Available in the Messages API for all models. The Messages API is the only API listed for them, and Managed Agents isn't.

A streaming refusal is a stop by a safety classifier while the response streams. On any of these platforms, write your handler for the Messages API signal: the stream ends with `stop_reason` `"refusal"`, and your app discards the partial text that it already showed.